A sailing passage planner reasons through tides and weather windows on Claude Fable 5.1. To save money, its developer would like an older Claude model, one that cannot read Fable 5.1's thinking blocks, to answer some turns in the middle of the chat while still building on that reasoning.

Both cannot be had on the same turn. The Claude API drops thinking blocks that the current model cannot read, and no rearranging of the history changes that. The choice depends on what the product needs.

If those turns need the reasoning, keep the conversation on the model that produced it and change models only at conversation boundaries, for instance when the sailor starts planning a new trip. If those turns need the older model, accept that they run without the newer reasoning. Either way, keep sending the same `messages` with thinking blocks included.